**Does `instructions` get appended to Claude's built-in compaction prompt?**

*I want summaries of my coding sessions to keep variable names. I figured I'd add one line and the standard guidance would still apply.*

It would not apply. In the Claude Messages API's threshold compaction beta (header `compact-2026-01-12`), which summarizes older context at a token threshold, the `instructions` parameter of the `compact_20260112` edit is a custom summarization prompt. It replaces the default completely, and nothing is merged. The C# and Go SDKs spell it `Instructions`.

An edit for your case, placed in `context_management.edits`, looks like this:

```json
{
  "type": "compact_20260112",
  "instructions": "Focus on preserving code snippets, variable names, and technical decisions."
}
```

Because your text takes the place of the whole default prompt, write in any other guidance you want the summary to follow. Leaving `instructions` at its default of `null` keeps the built-in prompt.